# Single-user and batch operations in the Zoom Contact Center API compared

The Users tag of the Zoom Contact Center API offers several actions in two forms, one for a single user and one for a batch. The table pairs them as they appear in the endpoint inventory of the Zoom plugin for Claude, with operation IDs in parentheses.

| Action | One user | Batch |
|---|---|---|
| Create profile | POST `/contact_center/users` (`createUser`) | POST `/contact_center/users/batch` (`BatchCreateUsers`) |
| Update profile | PATCH `/contact_center/users/{userId}` (`userUpdate`) | PATCH `/contact_center/users` (`BatchUpdateUsers`) |
| Delete profile | DELETE `/contact_center/users/{userId}` (`userDelete`) | DELETE `/contact_center/users` (`batchDeleteUsers`) |
| Update status | PATCH `/contact_center/users/{userId}/status` (`Updateauser'sstatus`) | PATCH `/contact_center/users/status` (`Batchupdateuserstatus`) |

The batch column is not uniform. Batch update and batch delete use the bare collection path `/contact_center/users`, while batch creation uses the `/batch` suffix and POST on the bare path creates a single profile. For status, the batch path is the single-user path without the `{userId}` segment.

Reading profiles splits differently: GET `/contact_center/users` lists them (`users`), and GET `/contact_center/users/{userId}` returns one (`userGet`).

One operation with "batch" in its name still addresses a single user. PATCH `/contact_center/users/{userId}/opt_in_out_queues` (`BatchOptInOrOutUserQueues`) batch opts that user in or out of queues, and GET `/contact_center/users/{userId}/queues` (`listUserQueues`) lists the user's queues. A user's recordings are also reached through the user ID: on `/contact_center/users/{userId}/recordings`, GET lists them (`listUserRecordings`) and DELETE deletes them (`deleteUserRecordings`).